# Design note: reading a skill versus loading it in MCP

SEP-2640 (Skills Extension, created 2026-04-23) serves Agent Skills as Model Context Protocol resources and adds no skill-specific way to read them. The standard `resources/read` method acts as transport, handing bytes to whoever asks. Fetching a `SKILL.md` with it does not switch the skill on.

Many routes lead to the same file. A server MAY name skill URIs in its `instructions` field, which puts them in the model's context and makes them readable with no discovery machinery in the host. A generic resource-reading tool can fetch one, and so can a resource browser or a person inspecting the server.

Only one route activates a skill, and that is the host's own skill-loading path. It does three things: it verifies the content against the skill's entry (the metadata and digests from `skills/list` or `skills/get`), applies whatever user approval is required, and begins the period during which the host is acting on the skill.

A `SKILL.md` read by any other route MUST NOT be treated as a load. No approval follows from it, no window opens, and the skill's supporting files gain no standing. What came back is ordinary resource content, and a host passing it to the model SHOULD present it that way and not as a loaded skill. A host that would like such a read to load the skill redirects it into the loading path.

Path resolution for nested skills, in contrast, ignores the route. A relative reference in a nested skill's `SKILL.md` resolves against that nested skill's own root directory, however the file was reached.